`anthropic-user-profile-id` is the Claude API request header that names a linked customer's user profile, the record in the developer's organization that stands for that customer. Under Linked billing (beta), each request that the app's operator service account (a non-human account in the developer's Claude organization) sends for a linked customer includes it. The header identifies the customer, while the request body determines who pays.

```
anthropic-user-profile-id: <user profile ID>
```